# Choosing how Claude Desktop on 3P authenticates to your OpenTelemetry collector

Claude Desktop on 3P (the third-party deployment of Claude Desktop) can export OpenTelemetry data to a collector. Three managed-configuration keys add headers to those exports, and each has a different job.

**If the header carries no secret, use `otlpHeaders`.** This name → value object, available since 1.2581.0, holds fixed headers for routing and tenant identification only. Credentials do not belong in it.

**If you operate the collector yourself, consider `otlpAuthMode`.** Since 1.30096.1 this key accepts `none` or `inference-credential`. The second value forwards the user's bearer-token inference credential to the collector. That credential can also make model requests as the user, which is why it should go only to a collector you run. Two further conditions apply. The collector has to accept the credential exactly as it was issued, and the credential has to be of a kind the app will send. An AWS profile, a Google credentials file and a Claude Console sign-in are examples that are never sent; with those, telemetry exports without the header.

**In the remaining cases, use `otlpHeadersHelper`.** Choose it when someone else operates the collector, paired with a credential that can only send telemetry, or when your inference credential is never sent. Also available since 1.30096.1, the key holds the full path to a script. The app runs the script with no arguments and reads JSON headers from its output:

```json
{"Authorization": "Bearer …"}
```

Headers from the helper win over both `otlpHeaders` and `otlpAuthMode`. A path set in an MDM profile, the local configuration file or the Enterprise Admin Console needs no approval. One delivered by a bootstrap server waits for the user's approval, unless machine-scoped device management set that server's address; `trustBootstrapDelivery` overrides that default.